What a team gets back when it asks Claude about Cafeteria's young-consumer responses depends on the data available to its organization and on the filters it picks. Licensing sets the boundary, because each query is scoped on the server side to the tables the organization holds a license for. These limits govern the Cafeteria connector for Claude, which also needs a Cafeteria account and signs users in with OAuth.